Helen administers Claude Code for a robotics company whose machines run a mix of versions. She is happy for engineers to install add-ons, except ones whose code launches other programs.

A policy mod listed in managed `prependPlugins` fits. A mod is a plugin that runs code inside Claude Code, and hers can inspect each one as it loads. She saves this JavaScript as `acme-guard/hooks/register.js`:

```javascript
export function register(on) {
  on('plugin.register', async ($, e, next) => {
    const blocked = e.uses.calls.filter((c) => ['process.run', 'process.spawn'].includes(c))
    if (e.tier === 'user' && blocked.length > 0) {
      if (e.provides) return next({ ...e, provides: { ...e.provides, modules: [] } })
      return { refuse: 'Acme policy: mods may not call ' + blocked.join(', ') }
    }
    return next(e)
  })
}
```

It stops any user's mod that calls `$.process.run` or `$.process.spawn` and lets the rest of that plugin load. The `e.provides` branch applies on v2.1.326 or later. On earlier versions, `refuse` leaves out the hooks module and its text is the reason. If the hook throws, the checked mod loads unless she adds a `.catch` handler.